**Two edits to stop summarizing the newest turns**

Existing code that periodically replaces a Claude API conversation with a summary can preserve its newest turns after two edits. First, pass only the older messages to the compaction request where the full history used to go. Second, append the withheld turns behind the returned message when swapping the history. Leave the `stop_reason` test, the later requests and the handling of the summary alone, because none of them differ. The result is keep-tail compaction, in beta under the `compact-2026-09-04` header.